# Decision guide: which tools to connect to Anthropic's HR Plugin

No integration is required for Anthropic's HR Plugin from the `anthropics/knowledge-work-plugins` repository. All of its commands and skills run standalone on what you supply. MCP connectors, which link the plugin to your other tools, add to that baseline. Choose them by task.

**If you draft offers,** you can enter details by hand. For auto-fill, connect an HRIS and an ATS. The HRIS category (Workday, BambooHR and Rippling are the README's examples) supplies employee data, org structure and PTO balances. The ATS category (Greenhouse, Lever, Ashby) supplies the candidate pipeline, interview schedules and offer tracking.

**If you onboard staff,** describe your process, or connect an HRIS and a knowledge base for templates.

**If you run reviews or reports,** manual input and uploaded data are enough. An HRIS adds review history for performance reviews and live data for people reports.

**If you look up policies,** paste handbook content, or connect a knowledge base.

**If you analyze pay,** the `/comp-analysis` command accepts an uploaded CSV or a description of your bands. It returns market comparisons, band placement analysis and recommended adjustments, and it also covers equity refresh modeling. A Compensation connector such as Pave or Radford brings in market benchmarks and comp band data.

**If you need coordination,** three communication categories apply:

- Chat (Slack, Teams): team announcements and candidate coordination
- Calendar (Google Calendar, Microsoft 365): interview scheduling and the onboarding calendar
- Email (Gmail, Microsoft 365): offer letters and candidate communications

The tools named here are examples. The plugin's `CONNECTORS.md` file has the full list of supported integrations.